**Q: How do I make individual words bold, underlined, highlighted and so on when building a Word file with the `docx` JavaScript library?**

Put the words in their own `TextRun` and pass formatting options alongside `text`. The docx-js.md tutorial in Anthropic's Resume Generator demo shows these:

```javascript
new TextRun({ text: "Bold", bold: true }),
new TextRun({ text: "Italic", italics: true }),
new TextRun({ text: "Underlined", underline: { type: UnderlineType.DOUBLE, color: "FF0000" } }),
new TextRun({ text: "Colored", color: "FF0000", size: 28, font: "Arial" }),
new TextRun({ text: "Highlighted", highlight: "yellow" }),
new TextRun({ text: "Strikethrough", strike: true }),
new TextRun({ text: "x2", superScript: true }),
new TextRun({ text: "H2O", subScript: true }),
new TextRun({ text: "SMALL CAPS", smallCaps: true })
```

Watch the spellings: the italic option is `italics`, strikethrough is `strike`, and `superScript`, `subScript` and `smallCaps` use a capital letter in the middle. The `underline` option takes an object with a `type` and a `color`.